**Features and read-back in the C2 build**

The C2 build in Claude for Manufacturing's rfq-to-quote skill models a part from its drawing with features taken prismatic first: sketch, extrude, hole or cut, fillet, chamfer. Each feature row carries its dimension, its tolerance as read, its `reading_basis`, and its view and zone. Afterward the skill has Claude read back the bodies, bounding box and volume and check them against a hand calculation from the drawing's dimensions. Both results are recorded in `model_checks`.